**Review comments on a team's Claude Code plugin and permission setup**

A change request touched a plugin manifest, managed settings, a permission rule and a hook. The reviewer checked it against Claude Code 2.1.331 (November 23, 2026) and 2.1.332 (November 25, 2026).

**Plugin manifest.** "You want the formatter plugin to arrive together with ours, and you want teammates to be able to turn it off. List it under `optionalDependencies`, which 2.1.331 added to plugin manifests. Plugins listed there install with the plugin that lists them and can be disabled or uninstalled on their own."

**Managed marketplace.** "Our marketplace is in managed `extraKnownMarketplaces`, and your description says it should not update by itself. The 2.1.331 notes announced that in a future release, on or after November 30, 2026, those marketplaces would auto-update by default. Add the opt-out to its entry:"

```json
"autoUpdate": false
```

**Permission rule.** The proposed rule was:

```
rm -rf
```

"This has no tool name, so it would be skipped at the next start. From 2.1.332, `/permissions` refuses a rule like this and shows the reason. Add the tool name and enter it through `/permissions` to see whether it is accepted."

**Hook.** The `PermissionDenied` hook answered with:

```
retry: true
```

"Your comment says this makes Claude repeat any refused call. Please correct it. Version 2.1.331 changed what this value tells Claude: make the refused call again only if the user asked for that call."